# Design Note: Questions First, Scaffold Second

Agent skills are portable instruction sets that supply an AI coding assistant with domain knowledge for a task. In Model Context Protocol (MCP) development, that knowledge is a set of design decisions about deployment model, tool patterns and auth. Encoding them in a skill lets the agent interrogate a use case and scaffold a server that fits.

In the `mcp-server-dev` plugin, `build-mcp-server` is the entry point. It examines the use case, selects a deployment model and tool-design pattern, and routes to specialized skills.

**Discovery.** No code is written until a short round of questions is done. The agent asks what the server connects to (a cloud API, a local process, the filesystem or hardware) and who will use it (the developer alone, a team, or anyone who installs it). It asks whether the action surface is a handful of operations or a wrapper for a large API, and whether upstream auth means API keys, OAuth 2.0 or none. It also asks how users interact: plain text results, structured input via elicitation, or rich UI widgets. An opening message that already answers these points sends the agent directly to the recommendation.

**Recommendation.** Discovery ends in one of four paths, which determines the scaffold: remote Streamable HTTP, MCP apps, MCP Bundles (MCPB), or local stdio.

**Routing.** The interaction question shows how a handoff works. Suppose users need a searchable picker or a live dashboard, and elicitation's flat-form constraints don't fit. The entry skill then hands off to `build-mcp-app`, which adds interactive widgets such as forms, pickers, charts and dashboards, rendered inline in chat.